Kenji runs a small moving company and tracks contractor payments in an app that doesn't appear among the tools his assistant mentions for tax prep. He assumes he is stuck.

The tax-season-organizer skill in Anthropic's small-business plugin says otherwise. It calls its named connectors "the tested paths, not a wall." When an owner wants the flow to use a tool that isn't connected or listed, the skill tells Claude to offer `build-connector`. That skill checks the connector directory first and otherwise connects through Zapier. It never hand-builds against a raw API.

Once the connection exists, Kenji's app joins the tax-season-organizer skill like any other optional connector. It does not get looser rules: it operates under the same approval gates as the others. In this plugin every skill pauses before taking action, so nothing sends, posts or gets paid without the owner's say-so.